A Claude Desktop deployment on Foundry can be given two Entra ID identifiers through managed configuration: the tenant ID and the client ID. Each is a string, and JSON configurations put them directly in the `credential` object under `inference`:

```json
{
  "inference": {
    "credential": {
      "tenantId": "<string>",
      "clientId": "<string>"
    }
  }
}
```

In a plist or the registry, the tenant ID uses the MDM key `inferenceFoundryTenantId` and the client ID uses `inferenceFoundryClientId`. The pair was released on 2026-05-26 in Claude Desktop v1.9255.0.